**What is the Long Session plugin for Claude, and what does it actually do?**

Long Session is a plugin listed on the Claude marketplace at claude.com/marketplace/plugins/long-session. Its listing describes three jobs. First, it tells Claude to write a handoff when the context passes a token threshold; a handoff is a document that lets a fresh Claude Code session continue the current work without the current conversation. Second, Long Session checks CLAUDE.md and skill files against size budgets. Third, it adds a measured git and handoff board at session start. The marketplace page offers an "Add to Claude" link for the plugin.